When a hook script in Claude Code needs to know which skill is about to run a shell command at load time, and where that skill came from, two fields answer it. Values like `userSettings`, `projectSettings`, `policySettings`, `plugin`, and `builtin` appear in `command_source`. A name like `pr-summary`, or `my-plugin:deploy` when the skill ships in a plugin, appears in `command_name`. Both are delivered to hooks on the `PreSkillShellCommand` event, which runs before such injected commands and requires Claude Code v2.1.332 or later.